**Is there a plain API key for Claude in Amazon Bedrock?**

*The tool I'm integrating can set headers, but it can't sign AWS requests. Am I stuck?*

You aren't. A bearer token lets you call Claude in Amazon Bedrock, on the `bedrock-mantle` endpoint, with no AWS credential signing at all. AWS's name for this token is an Amazon Bedrock API key, and software that is unable to sign requests is exactly the case it serves.

Be aware of where it ranks, though. Among the three authentication paths (Bedrock service role, IAM assumed roles, and bearer tokens), it is the least preferred, since AWS recommends signing with temporary AWS credentials whenever possible. For components that are able to sign, follow that recommendation.